**Q: Several outcomes are still open on our self-hosted Claude Managed Agents 0.16.0 server. Will they get their verdicts once 0.20.0 is up?**

They won't. Releases after 0.16.0 removed outcomes, and an outcome that's still open when you upgrade gets no verdict. Let the open ones finish on the old release first.

Client code has to change as well. On 0.20.0, sending a `user.define_outcome` event returns a `400` error. Send the task in a `user.message` event instead. Search your clients for `user.define_outcome` ahead of the maintenance window so that those requests don't start failing after the switch.